Halfway through a live broadcast, a community radio station's Ruby program stops producing the song introductions that it gets from Claude. The volunteer who built it authenticated with `ant auth login`, suspects that the sign-in has lapsed, and doesn't want to kill a process that also drives the on-air playlist.

The process can keep running. The Anthropic Ruby SDK never renews the access token stored by `ant auth login`, but it does read a renewed token on its next request to the Claude API. In another terminal, the volunteer runs:

```bash
ant auth print-credentials --access-token > /dev/null
```

If the token has expired or expires within 2 minutes, this renews it and saves the new one, while the redirect hides it from the screen. No restart is needed afterward. A warning that the token couldn't be renewed means signing in again with `ant auth login`.